**Writing a test that asserts our requests stay stable for Claude Mythos 5.2. Which fields should it compare?**

Compare three things between consecutive requests: the top-level `system` prompt, the set of `tools`, and every message that comes before the `thinking` block. Those are the parts covered by preserved thinking, the check that Claude Mythos 5.2 and the other preserved-thinking models run on replayed reasoning. The block's `signature` holds a record of those parts from when the block was produced. On replay, the Claude API recomputes the record from what your client sent and requires a match. Note that tools are treated as a set, so reordering the `tools` array is not an edit, while adding a tool to it is.